**How a Tier 7 export specification ends**

A Tier 7 specification in the `custom-connector` skill of Anthropic's Claude for Manufacturing plugin describes a scheduled export, and it always closes with three items. The first is how it fails: silently, when the folder stops getting newer. The second is how that is detected: the freshness check in the `data-consolidate` skill, which is mandatory for this reason. The third is who owns the export, given as a role such as "your ERP administrator", even when no name is known. Asking the user to designate someone does not count as naming the owner.